**I'm new to tool use with the Claude API. I figured one tool call meant one request. How many are really involved?**

In Anthropic's example of a Messages API tool loop, the count is two. Behind a single tool call there are two requests, and each has its own response, so you have two requests and two responses to read. The example is called "Reading the requests of a Messages API tool loop," and it is one of the thinking examples for Claude Platform. It follows both requests and both responses field by field, which makes it a good place to see what is exchanged for that one tool call.